**Q: Copied my `thinking` config with `budget_tokens` into a `claude-fable-5-2` request and got a 400. Is my budget too big?**

The size isn't the problem. Claude Fable 5.2 rejects `thinking: {"type": "enabled"}` with `budget_tokens` altogether, because adaptive thinking is always on for this model. Switching to `thinking: {"type": "disabled"}` won't get you past it either, since that also returns a 400 error.

Two forms work in the Messages API. Leave the `thinking` field out of the request, or send it like this:

```json
{
  "thinking": {"type": "adaptive"}
}
```

To control how deeply Claude Fable 5.2 thinks, use the effort parameter in place of a token budget. Its levels run from `low` to `max`, and the API default is `high`.